**Telling from an event that policy paused the call**

A dependency install such as `pip install -r requirements.txt` can be held for approval in Claude Managed Agents, which is in beta. The stream then carries an `agent.tool_use` event with `"name": "bash"` and `"input": {"command": "pip install -r requirements.txt"}`. Code that parses the permission fields should tolerate an `evaluation` `type` or `reason_code` it has never seen. For this call, the outcome reads `"evaluated_permission": "ask"`, and the policy responsible is named in `"evaluation": {"type": "always_ask"}`.